**"Many low-confidence" predictions in scArches mapping**

"Many low-confidence" is the label that the scArches reference in the scvi-tools skill of Anthropic's bio-research plugin gives to a mapping run in which many query cells receive uncertain cell-type predictions. Query cells are the new data being mapped onto a pre-trained reference model. The stated cause is that the query contains novel cell types, and the stated solution is to annotate the low-confidence cells manually. In the reference's pipeline, confidence is each cell's highest soft prediction from a scANVI label-transfer model:

```python
soft = query_model.predict(soft=True)
adata_query.obs["prediction_confidence"] = soft.max(axis=1)
```